ThoughtSpot Spotter is a plugin made by ThoughtSpot and listed in the Claude marketplace. Its listing lives at claude.com/marketplace/plugins/thoughtspot-spotter and offers an "Add to Claude" link. The tagline on that page reads "Your AI data analyst, from question to trusted insights," which presents the plugin as an AI analyst for working with data. In the listing's description, the product is called "Spotter by ThoughtSpot."